**Code review: defining an Outcome for a research brief**

The change under review uses the Anthropic Python SDK to start an Outcome, the grade-and-revise loop in the Claude Managed Agents beta.

```python
client.beta.sessions.events.send(
    session.id,
    betas=["managed-agents-2026-04-01"],
    events=[{
        "type": "user.define_outcome",
        "description": "Write a brief on DC fast-charging economics. Cover named-operator economics. Reply inline.",
        "rubric": {"type": "text", "content": "Check that /mnt/session/outputs/brief.md covers named-operator economics."},
        "max_iterations": 5,
    }],
)
```

**Call shape: approved.** An Outcome starts with a `user.define_outcome` event sent to the session through `client.beta.sessions.events.send`, with the beta flag included.

**Blocking: location conflict.** The description tells the writer agent to reply inline, while the rubric sends the grader agent to a file in `/mnt/session/outputs/`. When the two disagree on location or format, the loop returns `failed`. Remove "Reply inline" and ask for the file.

**Blocking: the rubric repeats the task.** A rubric should be more specific than the task it checks. In the Claude Cookbook version of this brief, the task says only "Named-operator economics." Its rubric demands the GAAP net income or net loss from a specific public charging operator's most recent 10-K or 10-Q, cited to the SEC filing itself on sec.gov. A press release, an earnings-call recap or a news article does not qualify. Set a bar of that kind here.

**Before production: move the rubric to a file.** Inline text suits a notebook. For production, upload the rubric once through the Files API and reference it, so that sessions can share it and reviewers can treat it like code:

```python
"rubric": {"type": "file", "file_id": rubric_file_id}
```

`rubric_file_id` stands for the ID of the uploaded file.